**Q: We have two clients attached to the same Managed Agents session. If both answer an approval request for a tool call, whose answer counts?**

In the reference custom tool loop for Claude Managed Agents (beta, TypeScript SDK), the first processed `user.tool_confirmation` event for that call is the decision, whoever sent it. That event carries the allow or deny answer for a call that paused for approval:

```typescript
await client.beta.sessions.events.send(session.id, {
  events: [
    { type: "user.tool_confirmation", tool_use_id: event.id, result: "allow" }
  ]
});
```

Here `event` is the `agent.custom_tool_use` event being answered. The sender can be another client or an earlier run of the same process before a restart. The same rule means a script with access to an API key can approve its own call, so keep credentials out of its reach.